A developer preparing a Claude Messages API request in which a slow tool's result arrives later might look for a beta header that switches the behavior on. There is none to add for this feature. Declaring the wait tool and returning a `tool_result` with `status: "running"` are the steps involved in using async tools, and neither step calls for a dedicated beta header.